**Q: Do we need customer-managed key access if the customer is only bringing a bucket?**

Not for the bucket alone. Setting up a customer's own bucket for Enterprise Frontier Safeguards (EFS) on Claude Platform requires the Organization Admin role and your organization's access to EFS. Access to customer-managed keys becomes a requirement if your organization registers a customer's key. So a bucket-only setup needs an Organization Admin and EFS access, while a setup in which you also register the customer's key needs access to customer-managed keys on top of those. Check your organization's access before you begin. During the beta, also talk to your Anthropic account team before attaching the bucket or registering the key.